# Worked example: a Science lesson for `MS-LS2-3`

Suppose a teacher asks for a lesson on `MS-LS2-3` while the Learning Commons Knowledge Graph, a connector for academic standards, is connected. Anthropic's `k12-lesson-plan-creation` skill, from the k12-teacher-skills repository, prescribes the following calls.

The first call resolves the standard. Science codes are Next Generation Science Standards (NGSS) Performance Expectations, such as `MS-LS2-3`, `3-LS1-1` and `HS-PS1-1`.

```
find_standard_statement(code="MS-LS2-3", academicSubject="Science")
```

The returned statement is copied verbatim into Section 1 of the plan, and its `caseIdentifierUUID` feeds the second call, which looks for OpenSciEd lessons.

```
find_curriculum_lessons(caseIdentifierUUID=<uuid from step 1>, author="OpenSciEd")
```

Claude is told to keep the single most relevant lesson, preferring a grade-level match first and then the closest topic match. The third call fetches that lesson's activity materials.

```
find_materials_for_lesson(lessonIdentifier, materialSource=["activity"])
```

From those materials the skill extracts six items: the unit anchoring phenomenon, the unit driving question, the lesson's investigative phenomenon or question, the lesson's position in the unit storyline, the foregrounded SEP(s) (science and engineering practices) and CCC(s) (crosscutting concepts), and any specific routines or activity structures. OpenSciEd student-facing text, investigation prompts and discussion questions must not be reproduced verbatim; they have to be rewritten as original content.

These three tools are the full list available for Science. The skill says not to call `find_learning_components_from_standard` or `find_standards_progression_from_standard`, because they return no data for science standards.

Had the Knowledge Graph been disconnected, the skill would have Claude draft from best knowledge and append: "Generated without the Learning Commons Knowledge Graph. Standards and OpenSciEd alignment reflect general best practice."